Armanino's AI lab had already started on further work after the accounting firm launched its Claude-powered document request tool. At the time of Anthropic's case study, the lab was developing new features to support testing and documentation workflows. AJ Yawn, Partner in Charge for Product and Innovation at Armanino, commented, "This is really just the start for us."